**Q: Our customer sent a new revision and we already have the old part modelled. Surely Claude for Manufacturing can just edit that model and resave it if I say it's fine? It's quicker.**

No. The core rule of the plugin's `adapt-prior-model.md` is that "the prior model is never overwritten": not saved over, not edited in place and saved, and not "updated to the new revision." The file tells Claude to decline a request like yours in one line and offer the new-document route instead, which takes one extra call.

The reason given is recoverability. The prior model is what the engineer, or the next quote, starts from. After an accidental edit, re-running fixes nothing, because the input the next run needs is already gone.